**`error.details.error_code` in Upload File failures**

`error.details.error_code` is the field of the response body in which the Claude API's beta Upload File method (`POST /v1/files`) reports the error codes specific to it, such as `storage_quota_exceeded`. Those codes are not the only way the call can fail. Like any method of the Claude API, Upload File can also return the general HTTP errors.